**The theme classification tab**

The theme classification tab is part of a feedback analysis workbook, the spreadsheet that the Claude app creates after reading user feedback. It shows which pieces of feedback were tagged with which themes. With it, a user can audit Claude's work, check whether anything was miscategorized and identify edge cases. The tab serves as a validation layer to go through before findings are presented to stakeholders.